An operations analyst named Farid runs a monthly tidy-up of memory stores on Amazon Bedrock. So far he has marked a store as "removed" in his log the moment he sends the request, and he would prefer to record something that the service itself sent back.

The Claude API's beta Delete a Memory Store endpoint on Amazon Bedrock, `DELETE /anthropic/v1/memory_stores/{memory_store_id}`, gives him that. It returns a `BetaManagedAgentsDeletedMemoryStore` object, which is the confirmation that a `memory_store` was deleted. Farid can change his job so that it waits for this object and writes the log entry only after it arrives. Once he has the confirmation, the store is permanently gone: the deletion can't be reversed, and the store's ID won't be taken by any other store.